**I'm calling Claude Managed Agents over plain HTTP instead of using the SDK. My teammate's SDK code has no special headers. Is there something I need that she doesn't?**

Yes, the beta header. Claude Managed Agents is in beta, and each request to one of its endpoints has to carry that header. Your teammate never writes it because the SDK sets it automatically, as does the `ant` CLI. With raw HTTP, you add it yourself:

```
anthropic-beta: managed-agents-2026-04-01
```

Send it on every Managed Agents request. There is one override: when the documentation page for the particular feature you're calling gives different header instructions, those instructions win over this default.